Enterprise Frontier Safeguards (EFS) on an Amazon Bedrock platform account should be on only for the Bedrock projects of eligible end customers. Each end customer must have their own isolated project, and the platform attests to each one's eligibility separately. Enabling EFS for the whole AWS account or AWS Organization defeats that isolation. It can also cause requests that don't name a linked project to fail with a 400 error.